Before recommending a connector to her department, a business analyst named Sofia wants an exact inventory of the operations that an AI assistant could call against the team's OpenText delivery product.

The OpenText SDP plugin on the Claude marketplace, which is the official Model Context Protocol (MCP) server for OpenText delivery products according to its listing, provides nine tools:

```
add_comment
create_entity
get_entities
get_entity
get_entity_field_metadata
get_entity_labels
get_entity_type_metadata
get_entity_types
update_entity
```

Sofia can sort the names into two groups. Six begin with `get_`: `get_entities`, `get_entity`, `get_entity_field_metadata`, `get_entity_labels`, `get_entity_type_metadata` and `get_entity_types`. The other three are `add_comment`, `create_entity` and `update_entity`. The split lines up with the listing's statement that AI tools get read and write access to backlog, work items and delivery data once the server is enabled.